Whenever Chiara changed something about her Claude Code plugins, she quit and relaunched the program to pick up the change, breaking her flow in the middle of a task.

The command `/reload-plugins [--force]` removes that step. It reloads all active plugins so that pending changes apply without a restart, then reports a count for each reloaded component and flags any load errors.

One afternoon the command printed a warning and skipped the reload. That happens when reloading would change which MCP tools are loaded and thereby invalidate the prompt cache. Chiara needed the new tools immediately and accepted losing the cache, so she ran the second form:

```
/reload-plugins
/reload-plugins --force
```

Without `--force`, Claude Code warns and skips the reload in that situation.